**Q: Our conflicts check is still in progress. That blocks `/matter-intake` until it comes back clean, doesn't it?**

A check in progress doesn't block it. The `/matter-intake` skill in Anthropic's litigation-legal plugin proceeds when the conflicts status is `cleared`, and it also proceeds when the status is `pending`. The difference is what happens to the record. With `pending`, the outstanding conflicts are flagged prominently in `matter.md`, the matter's narrative file, and in the matter's row in the `_log.yaml` log. They then surface again on every `/matter-update` and in `/portfolio-status` until they are resolved. The status that does stop the intake is `not-run`.